At a bank with thousands of Claude Enterprise members, Samuel's platform team keeps hearing the same complaint: people ask for more monthly usage, then sit paused for days with no answer. The people who see the requests say they can't commit money without asking finance.

This is a known pattern at scale. In Claude Enterprise, approvals for spend cap increases sit with the Owners, while the budget usually sits with someone else, so in-product requests can sometimes wait days for a decision.

Large organizations commonly route cap increase requests through their own ticketing instead. The tool for that is the Spend Limits API, part of the Claude Enterprise Admin API, which is in public beta. It can list, approve and deny requests as well as set limits. Samuel's team can list pending requests, open tickets that reach the budget holder, then approve or deny each request through the API.